**Code review: adding a forward proxy CA to `tunnel-gateway`**

This change rebuilds `tunnel-gateway`, an image of the MCP tunnel stack in Claude Enterprise, so that it trusts the certificate authority (CA) of a TLS-intercepting forward proxy. The author saved the CA and its private key in one file, copied the gateway digest from the registry, and planned to push every build under the same tag.

**Certificate file.** Remove the private key. `forward-proxy-ca.crt` should hold the forward proxy's CA certificate in PEM format, without a key and without other CAs. Save it in an empty directory.

**Digest.** Take it from the MCP tunnel releases page, which supplies the chart version and the three `sha256:` digests for the chart, gateway, and client. A registry value may belong to an older release, and older signed releases still pass the signature check. The same page lists a new `--certificate-identity-regexp` value for cosign if the signing identity changes.

**Dockerfile.** Put it next to the certificate, with these four lines:

```dockerfile
# check=skip=InvalidDefaultArgInFrom
ARG IMAGE
FROM ${IMAGE}
COPY --chmod=644 forward-proxy-ca.crt /etc/ssl/certs/forward-proxy-ca.crt
```

**Build command.** Feed the verified digest in through `IMAGE`, match `--platform` to the nodes or host, substitute your registry, and choose a fresh tag for every build:

```bash
docker build --platform linux/amd64 --build-arg IMAGE=us-docker.pkg.dev/anthropic-public-registry/images/tunnel-gateway@<gateway-digest> \
  -t registry.example.corp/tunnel-gateway:<chart-version>-1 . &&
  docker push registry.example.corp/tunnel-gateway:<chart-version>-1
```

**Change description.** It claims that the pushed image is signed by Anthropic. Only the published images are, so verification stops at those. Please correct the claim and name an owner, since keeping this image current falls to the team that builds it.